Checking a large set of documents against current sources is a typical job for batch processing in the Claude API, as are enriching a dataset from the web and running analysis code across many files. Any server tool (one that the API executes itself, such as web search) can take part. The agentic loop behaves as in a synchronous request but is allowed more iterations per turn. A turn that uses them up is continued by sending the returned content in a follow-up request, and its response is marked `stop_reason: "pause_turn"`.